An admin weighing a Claude Enterprise member's request for a higher limit needs to see the limit in effect now and how much has been spent this period. The Spend Limits API normally attaches both, live, to an increase request while its status is `pending`. Code should allow for the data being absent: a failure to compute it can leave `null` there, and resolved requests, whether `approved` or `denied`, carry `null` too. The field to read is `spend_summary`.